**What "Q1 2025" means when looking for rollup candidates**

When a user says "Q1 2025", Claude searches TRES Finance sub-transactions from `2025-01-01T00:00:00Z` to `2025-03-31T23:59:59Z`; when the user names no period, all history is searched. Either way, the dates affect only which activity the discovery queries examine, and they do not become the dates of any rule that gets created. The tres-rollup-rules skill in the TRES Finance plugin calls this optional period the analysis window.